Fetching a known set of Workspaces in one Claude API call is done by passing their IDs, 100 at most, to `GET /v1/organizations/workspaces` (List Workspaces). A requested Workspace can still be absent from the result. An archived one needs `include_archived` set to true, the organization's default Workspace needs `include_default` set to true, and any Workspace the caller can't list is dropped. The query parameter that takes these IDs is `ids[]`.